**A date for the maintenance calendar**

Farid plans quarterly maintenance for an engineering department whose Claude Code cloud sessions run in auto mode on company hardware. He wants to know whether anything forces an update this winter. The hardware hosts runners for a Claude Code self-hosted environment, in public beta on Team and Enterprise plans.

There is a deadline. Auto mode's checks are moving from Claude Code to the server, and runners should be updated before February 16, 2027. The target is the latest version of Claude Code, with v2.1.345 as the minimum. Runners that already have server-side checks on need the update too.

Farid schedules a trial on one runner in its own test environment first. Because the company sends traffic through a gateway, he also makes sure that it passes auto mode's checks through; the same applies to a proxy.